**Isn't Claude Cowork just another chat window with a different name? I already talk to Claude all day.**

No. The point of Claude Cowork is that it goes beyond chat: you use it to delegate real work to Claude. The Claude Academy course "Introduction to Claude Cowork" treats delegation as its throughline, and everything else that it teaches builds on that idea.

The exercises that the course suggests show what delegation looks like in practice. You can put a recurring deliverable on a schedule, install a plugin that matches your role and run it against this week's work, or hand off a task from your phone by running Cowork in the cloud, which is in beta and limited to eligible plans.